Trying out a new system prompt on a Claude Managed Agents agent does not require a second agent. Five parts of the agent's configuration can be swapped at session creation with an effect limited to that session: `model`, `system`, `tools`, `mcp_servers` and `skills`. The swap is made by passing `agent` as an object of type `"agent_with_overrides"`, which needs the agent's `id` and can go without a `version`, as this TypeScript example does.

```ts
await client.beta.sessions.create({
  agent: {
    type: "agent_with_overrides",
    id: agent.id,
    system: "You write unit tests.",
  },
  environment_id: environmentId,
});
```